The Linkly connector for Claude gives a user five kinds of capability on Linkly, the link-management and analytics platform. With it, the user can create branded short links, look up and search existing links, read click analytics, manage custom domains, and configure click webhooks. All of these actions take place within the user's own authenticated Linkly workspace.